**Proposal: give the sandbox image a Python entrypoint**

*Background.* Our Claude Managed Agents (beta) deployment runs one self-hosted sandbox per session. On the host, the Python SDK's `client.beta.environments.work.poller()` uses the environment key to claim sessions. Each container currently starts with `ant beta:worker run`.

*Problem.* We want memory sync settings other than the defaults. That is one of two cases that call for an SDK entrypoint in place of `ant beta:worker run`; serving custom tools is the other.

*Change.* The new entrypoint constructs `EnvironmentWorker` and calls `handle_item()`, which TypeScript names `handleItem()` and Go names `HandleItem()`. The basic structure follows.

```python
import asyncio
import contextlib
import signal
from anthropic import AsyncAnthropic
from anthropic.lib.environments import EnvironmentWorker


async def main() -> None:
    async with AsyncAnthropic() as client:
        worker = EnvironmentWorker(client, workdir="/workspace")
        task = asyncio.create_task(worker.handle_item())
        loop = asyncio.get_running_loop()
        for signum in (signal.SIGINT, signal.SIGTERM):
            loop.add_signal_handler(signum, task.cancel)
        with contextlib.suppress(asyncio.CancelledError):
            await task


asyncio.run(main())
```

*What stays the same.* Called with no arguments, `handle_item()` reads the `ANTHROPIC_*` variables that a spawn script forwards, so the host's list of forwarded names is unchanged. The poller keeps the environment key on the host. The launcher between host and container continues to send the work item's secret, the per-session credential issued by Anthropic, and never the environment key or an API key.

*Why the client is bare.* `AsyncAnthropic()` takes no credential here because the worker authenticates with `ANTHROPIC_WORK_SECRET`.

*Why the signal handlers matter.* When the container is stopped, `SIGINT` or `SIGTERM` cancels the task. That cancellation lets the worker upload changed memory files and remove the store directories before it exits.